The launcher at a comic-lettering studio passes a hand-picked list of environment variables into each short-lived container. The list was written before the agent began keeping notes on each series, and jobs that use notes now fail with `the work item carried no sessions token`.

In a Claude Managed Agents self-hosted sandbox (beta), a session with a memory store needs its per-session `secret` to reach the worker. The SDK's `EnvironmentWorker`, when servicing one already-claimed work item through `handle_item()` in Python, falls back to the `ANTHROPIC_WORK_SECRET` environment variable for that value. The fix is to add `ANTHROPIC_WORK_SECRET` to the variables that the launcher forwards into the sandbox.

The same log line can also mean that memory on self-hosted isn't enabled for the organization. If an in-process worker, which polls and runs in a single process, still logs it, the next step is contacting support.